`block.AsAny()` exposes the concrete type of each content block in `resp.Content`, and with the Claude API's beta compaction feature one possible type is `anthropic.BetaCompactionBlock`. A beta response in the Anthropic Go SDK can contain this block when compaction happens. The summary inside it can hold secrets, so it must not be logged or shown to users. The loop below counts such blocks without touching the summary.

```go
count := 0
for _, block := range resp.Content {
    if _, ok := block.AsAny().(anthropic.BetaCompactionBlock); ok {
        count++
    }
}
```